**Two clocks that can end a Claude API stream in Java**

Silence and total length are different reasons for a stream to stop in the Anthropic Java SDK. After streaming has begun, 5 minutes without any data causes a failure. A whole-request `timeout`, for instance `Duration.ofSeconds(30)`, cuts off a stream that lasts longer than the value, whether or not it was silent. To allow 15 quiet minutes, or unlimited quiet with `Duration.ZERO`, supply a `Timeout` with a `read` value as the streaming request's `timeout`:

```java
Timeout.builder().read(Duration.ofMinutes(15)).build()
```